An IT administrator is preparing classroom laptops for an agent-building course. He needs to know which library versions to install so that every machine matches, and under what licence the material is published.

Anthropic's "Ship Your First Managed Agent" workshop, in the anthropics/cwc-workshops repository, was tested with these versions:

```
anthropic==0.116.0
streamlit==1.46.1
```

Its `requirements.txt` pins both, so the ordinary setup step, run in a virtual environment on Python 3.10 or later, installs the tested versions:

```bash
pip install -r requirements.txt
```

The workshop is licensed under Apache 2.0, with the text in the `LICENSE` file. Its README also labels it a workshop sample that is not maintained and not accepting contributions.